A selectivity screen for binders designed against PD-L1 uses a counter-target, and the Binder Gauntlet sample (anthropics/life-sciences) offers one as an option under its specificity check A6. The counter-target is the IgV domain of the target's closest paralogue. That protein is human PD-L2, listed in UniProt as Q9BQ51.